**I went looking for a "model changed" event type in the stream and found none. Where's the signal?**

It comes as a content block. With server-side fallback (a Claude API beta, header `server-side-fallback-2026-07-01`, that retries refused requests on another model in the same call), a mid-stream handover shows up in a `content_block_start` event whose block has the type `fallback`. In a Python stream loop, catch it like this:

```python
for event in stream:
    match event.type:
        case "content_block_start":
            block = event.content_block
            if block.type == "fallback":
                model = block.to.model
```

`block.to.model` is the ID of the model taking over. Read it at the start event, because this block carries no deltas. Initialize `model` earlier from `event.message.model` on `message_start`.